While reading through a Zoom token response, a backend engineer at an events company spots an extra web address next to the access token. He wonders whether his calls will break unless he switches to it.

That field is `api_url`. According to the `build-zoom-rest-api-app` skill in the Zoom plugin (anthropics/knowledge-work-plugins), `api_url` in a Zoom OAuth token response indicates the user's region. The skill advises using regional base URLs for data residency compliance, and it lists hosts such as `https://api-eu.zoom.us/v2` for the European Union and `https://api-sg.zoom.us/v2` for Singapore.

His existing code will keep working. The skill notes that the global URL `https://api.zoom.us` can always be used regardless of the `api_url` value. The regional hosts exist for the data residency case, and the global host remains valid whatever region the token reports.